**Giving a model plain-language guidance about an MCP server**

A Model Context Protocol (MCP) server author may want the LLM to understand the server and its features better, with advice such as which tool to prefer for forecast lookups. Under version 2026-07-28, the server can send that prose in its `server/discover` answer, and a client can pass it on to the model, a system prompt being one place for it. Content that repeats the tool descriptions should stay out; what belongs is information that helps the model use the server well. The optional `DiscoverResult` field for this is `instructions`.